To stop paying for Claude Pro monthly and pay annually instead, a subscriber starts by opening Settings and going to Billing. The Pro subscription details are listed there with a button beside them, labeled "Adjust plan," which leads to the upgrade page. Selecting "Get Pro annual plan" on that page brings up a screen with the annual price. After reviewing the price, the subscriber finishes the change with the button labeled "Confirm subscription."